# Reading an MCP-Enabled Agent Definition Line by Line

The code below uses the `client.beta` namespace of the TypeScript SDK (`@anthropic-ai/sdk`) to define a Claude Managed Agents agent that reaches an MCP server, then starts a session. An agent is a persistent, versioned configuration, and a session is a run that references it.

```typescript
const agent = await client.beta.agents.create({
  name: "MCP Agent",
  model: "claude-opus-5-6",
  mcp_servers: [
    { type: "url", name: "my-tools", url: "https://my-mcp-server.example.com/sse" }, // A
  ],
  tools: [
    {
      type: "agent_toolset_20260401",
      default_config: { enabled: true, permission_policy: { type: "auto" } }, // B
      configs: [
        { name: "web_fetch", enabled: false }, // C
        { name: "web_search", enabled: false },
      ],
    },
    { type: "mcp_toolset", mcp_server_name: "my-tools" }, // D
  ],
});

const session = await client.beta.sessions.create({
  agent: agent.id, // E
  environment_id: environment.id,
  async_tools: { type: "enabled" },
  vault_ids: [vault.id], // F
});
```

**A.** The server entry gives a type, a name and a URL. It has no auth, because auth belongs in a vault.

**B.** `default_config` is the default configuration for the agent toolset. With the `auto` permission policy, a call can pause for your approval. If nobody is watching the run, answer `deny`, and never answer `allow` to every paused call.

**C.** Each object in `configs` addresses one tool by name. These two turn off both web tools; enable them only when the job needs the web.

**D.** This is the partner of line A. The value of `mcp_server_name` repeats the `name` declared there, and the connection takes both entries.

**E.** A plain ID is one accepted form. The other also names the version: `agent: { type: "agent", id: agent.id, version: agent.version }`. Either goes alongside `environment_id`.

**F.** The session supplies credentials. The attached vault holds the credentials for the MCP server URLs that the agent declared.

In production, `agents.create` belongs in setup rather than the request path; store the ID and reuse it.